**How long an MCP feature stays after deprecation**

Twelve months is the normal minimum time that a Model Context Protocol (MCP) feature stays in the specification after being marked Deprecated. A shorter floor of ninety days applies only under the expedited-removal exception in MCP's feature lifecycle and deprecation policy. Both figures are lower bounds: reaching them makes the feature eligible for removal and does not take it out. The removal itself may happen in a later revision, and the feature's state is then Removed.